**Fields of an iteration entry**

Each object inside `usage.iterations` describes one attempt made by server-side fallback, the Claude API beta that retries a refused request on another model. Two fields identify the attempt: `model` and `type`. Four fields count its own tokens: `input_tokens`, `output_tokens`, `cache_read_input_tokens` and `cache_creation_input_tokens`. In this entry, `FALLBACK_MODEL_ID` stands for the model that answered:

```json
{
  "type": "fallback_message",
  "model": "FALLBACK_MODEL_ID",
  "input_tokens": 412,
  "output_tokens": 264,
  "cache_read_input_tokens": 0,
  "cache_creation_input_tokens": 0
}
```